Whether a subagent or teammate in Claude Code follows your session's effort level depends on its model. If it shares the main conversation's model and has no other level set, it uses whatever you picked during the session or launched with via `--effort`. If it runs on another model, that choice has no effect on it. To control a subagent's level yourself, add `effort` to its definition.